On-demand compaction in tool-using conversations (Claude API beta, header `compact-2026-09-04`) comes with two requirements. If the last `assistant` turn ends in a tool call, that turn's tool results must be sent first, or the API rejects the compaction request. The request should also carry the same system prompt and tools as the rest of the conversation. On a model with preserved thinking, a mismatch in either invalidates the thinking in any turns the application keeps.